**Q: I've been assuming CData Connect AI is read-only, and that I'd need to run a separate server for each system, one for Salesforce, one for Snowflake and so on. Have I got that right?**

Both assumptions differ from what its Claude marketplace listing says. According to the listing, CData Connect AI connects Claude to read, write, and act on 350+ enterprise data sources in real time, so the described access goes beyond reading. Salesforce, Snowflake and NetSuite are the examples it names. The listing also says the connection runs through one fully hosted remote MCP (Model Context Protocol) server. That means a single hosted server covers the 350+ data sources, rather than one server that you run for each system.